**Q: I only ran the gateway check twice and Claude Tag says "Too many checks in a short time." How can I be over a limit already?**

The limit on the gateway connection check in Claude Tag's **Federated agent access** applies to the organization, and it counts checks by every admin, so colleagues' attempts add to yours. Another thing counts too: entering an address that is already registered runs the check again, unless the **Skip the check** option is selected. The message is followed by how long to wait, and waiting that long is the fix. If you were retyping an existing gateway's address to put it in a bundle, click **Add to bundle** in its row of the **Gateways** table instead.